**Q: Three choices in the Mode menu for Claude's Inference hooks. Are they three levels of strictness for outages?**

Only two of them concern outages. **Mode** sits under **Failure handling** on the Inference hooks settings page in claude.ai (Claude Enterprise only), and it decides what occurs while your AI security server, the endpoint that returns allow or deny verdicts, is unreachable or timing out.

- **Block the request** fails closed: inference stops when the server can't deliver a verdict.
- **Allow the request** fails open: the request proceeds to the model uninspected.
- **Shadow mode** is a rollout tool and not a failure policy. With **Enforce verdicts** on, the server returns verdicts and a deny blocks nothing.

Files follow slightly different rules: some failures can refuse a file under either of the first two options.